**My budget detector missed a pause because the thread said `end_turn`**

*In Claude Managed Agents I watch `session.thread_status_idle` for `budget_reached` to alert me about the spending cap. Yesterday a thread reported `end_turn`, no alert fired, and yet the session refused my next message. What did I get wrong?*

You are watching the wrong level. A thread's last model request can do two things at once: push the cost past the cap and finish the thread's turn. In that case the thread reports `stop_reason: end_turn`, while the session as a whole still reports `budget_reached`.

Move your check to the session-level `stop_reason`, which arrives on the `session.status_idle` event. Thread-level stop reasons can't be trusted to reveal the pause, so base the alert on the session's value.